**How to Check That Modernized Code Matches the Legacy System**

The steps below gather the validation advice in Anthropic's Code Modernization Playbook. The goal is functional equivalence: modernized code that behaves as the legacy system does.

1. **Assess testing and validation capabilities first.** An organization with comprehensive unit tests or evaluation suites can use them to validate functional equivalence.

2. **Build missing tests before attempting migration.** Without existing tests, identify the critical modules and create test suites with AI assistance alongside domain experts; the playbook recommends a professional services partner. Claude Code, an agentic coding tool, can speed this up, the playbook says, by analyzing existing code to understand expected behaviors and edge cases.

3. **Prove equivalence on one routine.** In weeks 3-4 of the playbook's example timeline, teams use Claude Code to extract business logic, document hidden dependencies and generate initial translations to Java or Python. They then build a proof of concept that modernizes a critical subroutine or calculation routine and shows side-by-side execution with identical outputs. This phase reveals complexities such as implicit precision handling and undocumented business rules.

4. **Run old and new in parallel.** For the first full migration, in weeks 5-8, implement parallel run capabilities, where modernized code operates alongside the legacy system and outputs are compared for validation. Challenges to address in this phase include binary-to-structured data format conversions, sequential-to-relational data transformations and reimplementing procedural subroutines as modern services.

The playbook adds that teams working with agentic coding tools like Claude Code benefit from automatic edge case discovery and test generation, which improve quality while reducing manual burden.